**Ctrl+O and Ctrl-R in Claude Code**

Ctrl+O became the keybinding for toggling the transcript in Claude Code 1.0.113, released September 13, 2025. That action had previously been bound to Ctrl+R. Ctrl-R received a different job in Claude Code 1.0.117 on September 19, 2025: history search, which recalled previous commands in the manner of bash and zsh.